An operations developer at a freight logistics firm wrote a script that gives a dispatcher engineer more Claude budget during outages. Afterward, nobody remembers what the number used to be.

In a Claude Enterprise organization, the Spend Limits API reports each member's effective spend limit, meaning the cap that currently applies to them. Read it and record it before raising anything, so the rollback has a value to restore. With the Python SDK's beta namespace and an Enterprise Admin API key holding `read:spend_limits`:

```python
client = anthropic.Anthropic()

effective_limits = client.beta.organization.spend_limits.effective.list(
    user_ids=["user_01AbCdEfGh"], period=["monthly"]
)

for effective_limit in effective_limits:
    scope = effective_limit.scope
    if scope.type == "user":
        amount = effective_limit.amount or "unlimited"
        print(f"{scope.user_id}: {effective_limit.period_to_date_spend} of {amount}")
```

Rows whose `scope.type` is `"user"` identify the member through `scope.user_id`. The `amount` field is the cap, with null meaning unlimited, and `period_to_date_spend` is the spend so far in the period.